A Developer API key is a secret that you create and send with each Claude API request. It fits two situations: code on a server that has no identity provider (a service that gives a workload a signed token saying what it is), and a tool that asks for a key. For Claude Console organizations, a Developer API key can reach one workspace or several.